**Q: Some behavior in our old codebase has no tests at all. I've heard the Claude Code Migration Kit accepts a few realistic scenarios for that instead of a full new suite. True?**

True. The kit's 00b judge-setup prompt says that where the old code clearly has a behavior with no test, Claude writes a real-world scenario, and that a small harness of a handful of such scenarios diffed against the original is enough.

This happens in the rewrite step. For behavior that does have portable tests, meaning tests expressible as an external call both implementations answer, Claude converts them into assertions that run against old and new code through the external interface. Both sides get the same inputs and the same expected outputs, and the results are diffed mechanically.